A front-end developer inherits a museum's events page. A predecessor had already set up several tools on it for AI agents, and she cannot tell which are fine as they stand and which are badly named or badly described.

The "Registered tools" part of a WebMCP Evaluator build plan addresses this. WebMCP Evaluator is a plugin in the Claude marketplace that reviews one public HTTPS page, and this part of its plan lists the WebMCP tools that the page already registers. Each tool carries one of three marks: keep, rename, or fix its description. She has the plugin review the events page and works down the list, leaving the tools marked keep alone, changing the names of those marked rename, and rewriting the descriptions flagged for fixing.